Splitting Claude Platform traffic so that only a portion gets Zero Data Retention with customer-owned storage takes more than one workspace, with the API key or workspace ID determining where each request goes. No per-model switch exists inside a workspace: all requests to all models there are treated alike, even for models with no data retention requirement. This is how the beta feature Enterprise Frontier Safeguards (EFS) is scoped.